**Before undoing an upgrade on self-hosted Claude Managed Agents, what should I capture about our grants, and what do I do with the vaults afterwards?**

Save the API's record of each active `wag` credential first. These are the vault credentials for workload authorization grants, the beta feature through which your server obtains an OAuth access token per agent for an MCP server.

From then on, leave every credential whose record you saved in place, and leave its vault too. The rule holds even if an error tells you to delete the credential. Running sessions whose `wag` credential or vault is deleted or archived call the MCP server with another credential or none. A restore can also remove a `wag` credential, which is why the records get saved beforehand.